**Q: If a company has zero debt, the dcf-model skill's discount rate is simply the cost of equity, isn't it? And what about one holding more cash than debt?**

A: Yes on the first point: with no debt, the weighted average cost of capital (WACC) equals the cost of equity. That is one of two special cases named by the dcf-model skill in the model-builder plugin of Anthropic's financial-services repository. The other is a net cash position. The skill defines net debt as total debt minus cash and equivalents, so when cash exceeds debt, net debt is negative. Since the debt weight is net debt divided by enterprise value, it may be negative as well, and the WACC calculation adjusts accordingly.